A recipe-costing tool for caterers prints whatever Claude's scripts output. Its Go code reads the printed text straight from each result and never asks whether that result holds output or an error.

The missing step is a type check. With the Anthropic Go SDK, the code execution tool `CodeExecutionTool20260521Param` (non-beta, used on `client.Messages.New`) returns a `BashCodeExecutionToolResultBlock`. That block's `Content` field is a union, one struct standing for more than one possible shape. `b.Content.Type` says which shape is present, so it is read before any other field. The value `"bash_code_execution_result"` marks a result with `Stdout` and `ReturnCode`; otherwise the code reads `ErrorCode`.

```go
case anthropic.BashCodeExecutionToolResultBlock:
    if b.Content.Type == "bash_code_execution_result" {
        fmt.Println("stdout:", b.Content.Stdout, "exit:", b.Content.ReturnCode)
    } else {
        fmt.Println("error:", b.Content.ErrorCode)
    }
```